**Voyage AI as Anthropic's embeddings partner**

Voyage AI is the company Anthropic has partnered with as its preferred provider for text embeddings, which are vectors of floating point numbers that represent text strings. The embeddings guide in Anthropic's Claude Cookbooks repository states the partnership and notes that Anthropic does not offer an embedding model of its own. The guide's instructions for getting embeddings use Voyage's service.